Discernment, the skill of judging what an AI model returns, is not optional in Claude Academy's "AI Fluency for K-12 Educators" course. The course tells teachers to evaluate AI outputs when accuracy matters, and it gives two concrete ways to act on that. A teacher can flag claims in the output that need to be verified, or the teacher can ask for citations.